**Q: Our project plan is honestly a jumble in my head right now. If I just ramble about it out loud, can Claude Whiteboards do anything useful with that?**

Yes. According to Anthropic's changelog entry of November 10, 2026, you can talk through a messy plan out loud in Claude Whiteboards, the beta shared board where a team brainstorms with Claude, and Claude can lay that plan out as a timeline. The timeline includes owners and dates, so it shows who is responsible and when. The starting material Anthropic describes is a messy plan, which means you don't have to organize it before you start talking.